**Q: I've written plenty of postmortems, and dead ends usually get lost. Does the findings file in Anthropic's "Ship Your First Managed Agent" workshop keep them, and how does it separate them from proof?**

It keeps them in their own field. The findings JSON, which the `incident-triage-runbook` skill in anthropics/cwc-workshops has the agent save when given an incident id, includes two separate arrays:

```json
{
  "evidence": ["one fact per line, with the number or timestamp that proves it"],
  "ruled_out": ["what you checked that turned out not to be the cause, and why"]
}
```

Each `evidence` entry is a single fact, accompanied by the number or timestamp that proves it. Each `ruled_out` entry records something the agent checked that turned out not to be the cause, together with the reason.